A bakery chain parses wholesale orders with the Claude API. During a cost search, one model tier clearly missed the required score at low effort, and the developer is torn between trying smaller models and turning effort up repeatedly until something passes.

The model × effort cost walk settles both questions. After a fail at tier k and effort e, it presumes by tier monotonicity that every lower tier also fails at effort e, and it steps right to higher effort on tier k. Limits apply once an incumbent exists, meaning a cell already promoted for clearing the quality floor at cost c*. The walk then enters only cells projected under c* and moves at most one or two notches, because quality is too weakly monotone in effort to chase further. A fail inside the eval's noise bar is re-tested before the step.